The final re-run closes a measured latency search for a Claude API workload. Both chosen results, the best at no more than today's cost and the best within the cost limit per task, are run again in a fresh pass over the eval's tasks. The numbers from this pass are the ones that get reported. With them in hand, the user makes the decision.